The Managed Agents MCP server (TypeScript), a quickstart in anthropics/claude-quickstarts, runs with Anthropic credentials that can see every agent and every session in the workspace. Unless an allowlist is set, whoever holds the server's bearer token gets that same reach through the model calling the tools. `list_agents` enumerates the agents, `get_agent` returns their full system prompts and tool configs, and `create_session` runs any of them on the owner's bill. Any `session_id` that the caller learns or guesses can be read, messaged, interrupted or archived.